**Side chats and `/btw` in Claude Science**

Side chats, including the `/btw` command, were part of the standalone Claude Science app and are not yet available in Claude Science (beta) in Claude. Anthropic is exploring ways to let users break in without stopping Claude's work. Existing side chats from the app also don't come over when projects are added to Claude.